**Q: I'm thinking of having Claude Science run code directly on Windows. I assume R and conda behave as usual there. Anything I'd lose?**

Yes, two things don't work yet when code runs directly on Windows: conda packages and Claude Science's built-in R.

R is still usable. Claude can run R scripts with the R that you've installed yourself, so an R workflow depends on having your own installation on the machine.

There is also a security warning to weigh before you choose this mode. Malicious code could reach other websites when Claude Science runs code directly on Windows.